**Which policy file governs a changed file**

Being closest to a changed file does not by itself put a policy file in charge. Three conditions must hold: the policy file enforces its rules, it covers the changed file, and one of its rules has a `verdict` key and applies to that file. Claude Approvals checks upward from the changed file's own directory, one changed file at a time, and the first `.claude/approvals.yml` meeting all three is called the deciding policy file.